**Telling a filesystem MCP server which directories it may use**

`@modelcontextprotocol/server-filesystem` learns its allowed directories by calling `roots/list`. For such a call to return roots during an MCP Inspector CLI run, they need to be configured for that server, which causes them to be advertised at connect. No command-line flag sets roots, and `roots/set` is not among the CLI's methods, so the only durable place to put them is the config file passed with `--config`.